**Q: Need the package identifiers for Claude Desktop's MSIX. Do they differ for the offline build or per architecture?**

They are the same everywhere. These values identify the Claude Desktop `.msix` package for Windows:

| Identifier | Value |
| - | - |
| Package name | `Claude` |
| Package family name | `Claude_pzs8sxrjxfjjc` |
| Publisher display name | Anthropic, PBC |

They apply both to the package from the download site and to the offline installer, and they stay constant across versions and architectures. In a Claude for Government deployment, you use the publisher or the package family name when writing AppLocker or App Control for Business rules that allow the package.